**`display_name:` at two levels (Claude Managed Agents vaults, Ruby SDK)**

`display_name:` appears on two different beta create calls in the Ruby SDK for Claude Managed Agents. Passed to `client.beta.vaults.create`, it names the vault, the container for MCP server credentials. Passed to `client.beta.vaults.credentials.create`, it names a single credential inside that vault. The two values are set separately. Below, `auth` stands for the credential's auth hash.

```ruby
vault = client.beta.vaults.create(
  display_name: "Alice",
  metadata: {external_user_id: "usr_abc123"}
)

credential = client.beta.vaults.credentials.create(
  vault.id,
  display_name: "Alice's Slack",
  auth: auth
)
```